# Decision guide: adding knowledge or capability to Claude Code

Claude Code's built-in tools are the foundation. When they are not enough, match the need to one of two groups: extensions, or context that persists between sessions.

## Extensions

Extensions form a layer on top of the core agentic loop, the cycle in which Claude gathers context, takes action and verifies results.

| Need | Extension |
| - | - |
| Extend what Claude knows | Skills |
| Connect to an external service | MCP servers |
| Automate a workflow | Hooks |
| Offload or delegate a task | Subagents |
| Interact with a browser | Claude in Chrome |

## Persistent context

**The project has instructions, conventions or context that Claude should know every session.** Write them in CLAUDE.md, a markdown file meant for project-specific material of this kind.

**The repository already has an AGENTS.md written for other coding agents.** Claude Code can read that file in place of a CLAUDE.md.

**Personal preferences come up during the work.** Auto memory covers these. It consists of learnings that Claude saves automatically as you work. While auto memory is on, the beginning of MEMORY.md loads at session start, up to the first 200 lines or 25KB, whichever limit is reached first.

## Choosing between CLAUDE.md and auto memory

The two differ in who does the writing. You store content in CLAUDE.md deliberately, while Claude records auto memory on its own. A convention that you want to state yourself for the project, such as how its files are named, fits CLAUDE.md. A preference that surfaces while you and Claude work together is the sort of learning that auto memory saves.